**I assumed the newest credential takes priority when vaults overlap. My session seems to use the older one. Bug?**

That isn't a bug. Claude Managed Agents (beta) settles overlaps by vault: when more than one vault in the session's `vault_ids` has a matching credential, the first vault with a match wins. A vault is a stored collection of credentials, and a session can reference several. Take this Python call:

```python
session = client.beta.sessions.create(
    agent=agent.id,
    environment_id=environment.id,
    vault_ids=[vault_a.id, vault_b.id],
)
```

If `vault_a` and `vault_b` both hold a credential for the same `mcp_server_url`, the one in `vault_a` is used. If only `vault_b` has a match, it is the first vault with a match and its credential applies. Put the vault you want preferred at the front.